Kenji, a freelance analyst, has inherited a client's Prefect workflows and is still learning the product. The tutorials he bookmarked may be out of date, and he wants to know what the official guidance says now and what changed in recent releases.

The Prefect plugin for Claude covers both questions with two documentation tools. According to its Claude marketplace listing, the plugin can search current Prefect documentation and release notes, and its tool list includes `docs_search_prefect` and `docs_get_release_notes`. The names mark the split: one searches Prefect's documentation, and the other gets release notes.

Kenji adds the plugin with "Add to Claude" on the marketplace page. He can then ask Claude to search the Prefect documentation for a topic or to pull up release notes. These two tools sit among the plugin's 15 hosted tools, which are read-only and also serve to inspect workflows in Prefect Cloud.